**Q: I was told the Richpanel connector for Claude is read-only, so it can look at tickets but not act on them. Is that accurate?**

No. The Richpanel AI connector in the Claude marketplace offers 21 tools, and ten of them work on conversations and tags in the Richpanel helpdesk:

- Messages, drafts and notes: `send_message`, `create_draft`, `add_private_note`
- Assignment and updates: `assign_conversation`, `snooze_conversation`, `update_conversation`, `update_conversation_status`
- Tags: `create_tag`, `add_tags_to_conversation`, `remove_tags_from_conversation`

The other eleven are lookup and analytics tools, such as `get_conversation`, `list_conversations` and `query_analytics`. With tools such as `send_message` and `update_conversation_status` in the set, the connector can take actions as well as retrieve information.